# Decision guide: §102 or §103 in a /claim-chart invalidity chart

In invalidity mode, the `/claim-chart` skill of the litigation-legal plugin (Anthropic's claude-for-legal repository) maps patent claim elements against prior-art references. Step 6 of its patent workflow sets the thresholds that sort a mapping into anticipation or obviousness.

**Does one reference contain every element?** If so, the threshold for anticipation under §102 is met. The skill's requirement is every element in a single reference.

**Are the elements found only in part, spread across references?** Then the case belongs under §103, obviousness, and not under §102.

**For §103, are the three components present?** The chart needs a primary reference, one or more secondary references, and a documented motivation under *KSR Int'l Co. v. Teleflex Inc.*, 550 U.S. 398 (2007). Claude is told to flag any explicit teaching, suggestion or motivation, any market or design-need motivation, and reasonable expectation of success.

**Have secondary considerations been flagged?** These also belong in the §103 analysis. Citing *Graham v. John Deere Co.*, 383 U.S. 1 (1966), the skill names five of them:

- commercial success
- long-felt need
- failure of others
- industry praise
- copying

**Is the burden stated on the chart?** On either path, invalidity must be shown by clear and convincing evidence, for which the skill cites *Microsoft Corp. v. i4i Ltd. P'ship*, 564 U.S. 91 (2011). Its guardrails direct Claude to put that standard on the chart, and the skill warns: "Prima facie in a chart is not proof at trial."